**What does "sampling" mean in MCP? I keep seeing the word and assumed it was about sampling data.**

It has nothing to do with taking data samples. In the Model Context Protocol (MCP), sampling is the way an MCP server gets access to a language model like Claude through the MCP client connected to it. The server doesn't call Claude directly. It sends the client a request that amounts to "Could you call Claude for me?", the client makes the call on the server's behalf, and the generated text goes back to the server. A server tool that needs a summary written, for instance, can obtain one through sampling while the actual call to Claude happens on the client side.